**Marketplace synchronization and files the scan cannot check**

Plugin marketplace synchronization in a Claude Enterprise organization treats files that the content scan cannot check in two ways while content scanning is on. For an update to an existing plugin, the synchronization skips the update if it finds the problem, and the served version (the one members receive) stays the same. For a plugin that is new to the marketplace, the plugin is stored, but its scan ends `errored`, which withholds it from members. Marketplace validation in the Plugins API reports no error for such files.